A compliance team that wants to examine what flows into Claude needs to see both the prompts and the responses that come back from tool calls, and it needs to see them before Claude does. For Claude Enterprise organizations, Anthropic provides this inspection and policy enforcement across surfaces including chat, Claude Code and Claude Cowork. The feature that does it, announced in beta on August 5, 2026, is called inference hooks.